Not qualifying for Enterprise Frontier Safeguards (EFS) changes the terms of service for one of your customers rather than ending it. You can go on serving that end customer, with standard data retention and human review, the arrangement described in the Covered models support article. This fallback belongs to offerings classified as promptable, which can provide EFS only to end customers who are eligible when first served.